Hunting for an Anthropic environment variable that would tell Terraform which organization to use, a developer on a homework-help app comes up empty. The project targets the Claude API directly.

With the Anthropic Terraform provider (`anthropics/anthropic`, in beta), `organization_id` is required on the Claude API, and only the provider block sets it. The way to feed it from outside is a declared Terraform variable:

```hcl
variable "organization_id" {
  type = string
}

provider "anthropic" {
  organization_id = var.organization_id
}
```

Setting `TF_VAR_organization_id` in the environment then fills that variable. The value is a UUID, and the developer can find it in two places: the Organization settings page of the Claude Console, or the output of the Anthropic CLI's `ant auth status` after a login.